**Q: I keep one long-running Slack thread with Claude and drop every request in there so it has all my history. A coworker says that's a bad habit. Is it?**

Your coworker is right. Each Claude Tag thread runs its own session, which carries the whole conversation into every reply, and a thread that accumulates many tasks eventually grows past what one session can hold.

Start a new thread for each new task. The fresh session begins with full room for the work, picks up any configuration changes made since the old thread began, and keeps each piece of work reviewable on its own. Stay in an existing thread only for follow-ups on the same task, where the context Claude already has is useful.